`composer require "anthropic-ai/sdk" "guzzlehttp/guzzle"` is the installation command for the official Anthropic SDK for PHP, the library that PHP code uses to call the Claude API. The command names two Composer packages in one line: `anthropic-ai/sdk`, which is the SDK itself, and `guzzlehttp/guzzle`, which is installed beside it.

```bash
composer require "anthropic-ai/sdk" "guzzlehttp/guzzle"
```